**Streaming Messages API: when to consider it in the Anthropic Python SDK**

The streaming Messages API is the option to consider for longer-running requests made with the Anthropic Python SDK. A large `max_tokens` value without streaming should be avoided. The reason lies in the network: some networks might drop a connection that stays idle for a period of time, and the request can then fail or time out with no response from Anthropic. To reduce this impact on some networks, the SDK sets a TCP socket keep-alive option. Passing a custom `http_client` to the client can override that setting.